**What's inside the SKILL.md that ppt-template-creator writes?**

The SKILL.md generated by ppt-template-creator, a skill in Anthropic's anthropics/financial-services repository, opens with a description aimed at company-branded pitch decks, board materials or client presentations. It then states the template's width, height and number of layouts on one line:

```markdown
Template: `assets/template.pptx` ([WIDTH]" x [HEIGHT]", [N] layouts)
```

A Key Layouts table lists each layout's index, name and use, such as a cover slide or a two-column layout. Each layout gets a Placeholder Mapping table with idx, type, position and use, and exact positions are required there. A Content Area Boundaries section records the safe area for custom shapes, tables and charts. Bracketed values are filled in from the template analysis.